Claude in Chrome delivers a product comparison as a Google Doc that highlights the winning product in each category, and it adds a quick recommendation. In a four-laptop example, the MacBook Pro 14" won processor, RAM and battery, the ThinkPad X1 Carbon won weight, and the HP Spectre x360 won price and storage. Claude then suggested the ThinkPad for portability and the MacBook for performance and battery regardless of price. The extension is available to paid plan subscribers.